Marisol has used Claude Code on her own for weekend projects, and now the logistics startup she joined wants six engineers on it. She wonders whether everyone has to sign up separately the way she did.

They don't, because Claude Code supports several authentication methods, and the right one depends on the setup. An individual user like Marisol can log in with a claude.ai account. A team has more choices: Claude for Teams or Claude for Enterprise, the Claude Console, or a cloud provider such as Amazon Bedrock, Google Cloud's Agent Platform, or Microsoft Foundry.

With Claude for Teams or Enterprise, each engineer logs in with the claude.ai account that the team admin invited. With the Claude Console, engineers use Console credentials. With a cloud provider, they set the required environment variables before running `claude`.